**Our Claude Enterprise usage is billed in "tokens." What is a token, and why would one chat cost more than another?**

A token is a small chunk of text. Claude counts tokens in both directions: as it reads what you send, and as it writes its response. On a typical Claude Enterprise agreement, those counts are how pooled consumption is measured, on top of the per-member platform fee. Since more text means more tokens, a longer prompt tends to cost more than a short one, and a long-running conversation tends to cost more than a brief exchange. The surface matters too: agentic work in Cowork or Claude Code tends to consume more per task than a single chat exchange.